**Q: Is there a common pattern for adding memory, tool search and web search to a Claude request in C#, or do I learn three styles?**

A single pattern covers all three. In the Claude API C# SDK you construct the tool's class and wrap it in a `ToolUnion`. Each is non-beta, so they are sent through `client.Messages.*`. The memory tool is added like this:

```csharp
Tools = [new ToolUnion(new MemoryTool20250818())]
```

The other two have details of their own. Tool search (`ToolSearchToolRegex20251119`) needs its `Type` set explicitly. Web search uses `WebSearchTool20260318` for Claude 4.6 and later models, Fable and Mythos included, and `WebSearchTool20250305()` for older models, Vertex, or Foundry deployments hosted on Azure.